Hikers ask a trail-guide app for route descriptions, and the app writes a history row for each request. After streaming was added, the table filled with duplicates: the insert sits inside the event loop and runs on everything that arrives.

How often each event of a Claude Messages stream fires decides where such work belongs. `message_start`, which contains message metadata, fires once at the beginning. `message_stop`, meaning the message is complete, fires once at the end. `content_block_delta` fires for each token or chunk of content. With the TypeScript SDK, where `stream` comes from `client.messages.stream(...)`:

```typescript
for await (const event of stream) {
  switch (event.type) {
    case "message_start":
      console.log("create history row");
      break;
    case "content_block_delta":
      if (event.delta.type === "text_delta") process.stdout.write(event.delta.text);
      break;
    case "message_stop":
      console.log("mark row complete");
      break;
  }
}
```

Per-request work goes on the two once-only events, and display updates go on the frequent one.